**Replace the summarizer or accept the lost reasoning**

An agent that summarizes old turns on the client and replays recent ones invalidates their thinking on Claude models with preserved thinking, including Opus 5.5 and later. Absent the `compact-2026-09-04` beta, two remedies change the scheme and two keep it. The team can hand the work to the API through server-side compaction or context editing if the product allows, or send only a summary and the new turn (simple compaction). To keep keep-tail or background compaction instead, it removes thinking from the retained turns deterministically and records the removal, or it sends `drop_block`.